**We're about to roll Claude Tag out to a lot of Slack channels. My lead says that going through Terraform gets us around the API's rate limits. True?**

Your lead is mistaken. The Claude Tag API's rate limits apply when you use the Anthropic Terraform provider, and so do its setting values and its error codes. A large apply is subject to the same rules as direct requests.

What the provider does take off your hands is the beta header. Claude Tag's API is a beta for Claude Enterprise organizations only, with the header value `experimental-claude-tag-2026-10-21`, and the provider sends that header itself. Your Terraform configuration doesn't need to set it.